By default, Claude Sonnet 5.6 answers with a 400 error when a returned thinking block follows a system prompt, tool list or earlier message that was edited. If your application truly has to make such an edit, a temporary workaround exists, though it can increase output tokens. Add the beta header `thinking-binding-controls-2026-08-01`, and for the rest of the conversation send this thinking configuration to the Messages API:

```json
"thinking": {
  "type": "adaptive",
  "block_binding": { "prefix_mismatch_behavior": "drop_block" }
}
```

The field is `prefix_mismatch_behavior`. The Java and PHP SDKs spell it `prefixMismatchBehavior`, while C# and Go use `PrefixMismatchBehavior`.